While drawing an architecture diagram for a new agent project, a solutions architect gets stuck on two boxes. She doesn't know who runs the service, and she doesn't know where the conversation history and the code execution belong on the page.

For Claude Managed Agents for Amazon Bedrock, announced by Anthropic in public preview, the operator is AWS. Anthropic describes two locations:

- Prompts, outputs, agent memory and session history stay within AWS.
- The tools and the environment that agents use to run code stay in the customer's own AWS account.

Her diagram therefore labels AWS as the operator, places the four kinds of data inside AWS, and places tools and the code environment inside her company's account. The other AWS option, Claude Managed Agents on Claude Platform on AWS, would be drawn differently, because there Anthropic operates the service and processes the data.